While browsing infrastructure examples, a developer at a construction estimating app finds a complete CloudFormation template for connecting a builder's own Amazon S3 bucket to Claude Platform. One value looks unfinished: `o-xxxxxxxxxx`. She wonders what to type there before deploying.

Nothing should be typed there, because the file isn't meant to be deployed. For a customer-held bucket under Enterprise Frontier Safeguards (EFS), Anthropic's documentation prints a CloudFormation template and a Terraform file as review-only copies. They define seven roles and show each role's full policy, so she and the builder can read what every role is allowed to do. In both copies, `o-xxxxxxxxxx` stands in for Anthropic's AWS organization ID, and a setup made from them fails **Test setup**.

The file to deploy comes from the Create in AWS step of the **Connect storage** dialog box, and the builder, as the customer, runs it.